`fallbacks`, the field for the Claude API's server-side fallback beta, works with tools under a few rules. Server tools, the MCP connector and the advisor tool carry over, and the fallback model can call them. Images from MCP tools are left out after a fallback model takes over, with no error. If the request uses forced tool use, each listed model must accept it, and async tools must be supported by each listed model. Default routing (`"default"`) skips models that don't support async tools.